# How to plan a new tracker for the Claude Agent SDK email agent demo

These steps follow the pattern of the examples in the UI State and Components Specification, a TypeScript design spec for the email agent in `anthropics/claude-agent-sdk-demos`. The spec is a plan and does not record shipped behavior. Each example use case is assembled from a state template, components, actions and listeners.

**Step 1: Write the UI state template.** This single `.ts` file describes the persistent data. It exports a `config` typed as `UIStateTemplate` of your state type, with `id`, `name`, `description` and `initialState`:

```typescript
export const config: UIStateTemplate<PackageTrackerState> = {
  id: "package_tracker",
  name: "Package Tracker",
  description: "Tracks package deliveries",
  initialState: { packages: [] }
};
```

An initial state can also hold running totals. The Subscription Manager, with ID `subscription_manager`, starts from `{ subscriptions: [], totalMonthly: 0, totalYearly: 0 }`.

**Step 2: List the components.** These `.tsx` React files render the same state in different ways. The Package Tracker has a timeline, a map and a list with filters.

**Step 3: List the actions.** Action `.ts` files change or export the state. For packages, they mark a delivery as arrived, report a missing or damaged item, and add a tracking number by hand. For subscriptions they are `add-subscription.ts`, `update-subscription-cost.ts` and `unsubscribe.ts`, which marks a subscription as cancelled.

**Step 4: List the listeners.** Listener `.ts` files update the state automatically from emails, and a use case can have more than one. The Package Tracker uses `shipping-notification-listener.ts` to spot shipping emails and add them to the tracker, and `delivery-update-listener.ts` to change status from carrier emails. The Subscription Manager has one, `billing-email-listener.ts`, which detects billing emails.